The `prompt` parameter and the `systemPrompt` option of the main `query()` call in the Claude Agent SDK are the two places to ask that a subagent's report reach the user word for word. A subagent is a separate agent instance that the main (parent) agent spawns for a focused subtask. Its final report goes to the parent, and the parent may condense that report when writing its own response. An instruction in either place asks the parent to reproduce the report verbatim.